`model` is required on every Claude Managed Agents agent object and accepts two types. As a string, it is just the Claude model ID. As an object, it has the form `{id, speed?, effort?, inference_geo?}`, where the question marks denote optional keys. Both of these are valid values:

```json
"claude-opus-5-6"
```

```json
{"id": "claude-opus-5-6", "effort": "high"}
```

The `effort` levels are `low`, `medium`, `high`, `xhigh` and `max`. The `speed` key selects fast mode on a model that has it.